Progress updates become less frequent under two conditions. One is a higher effort setting, and the other is a long chain of tool calls. The updates are short notes that Claude Opus 5.6, Claude Sonnet 5.5 and the other supported models write between tool calls about what they found and what comes next. They're displayed through a Messages API beta, `thinking-display-updates-2026-08-18`, and the system prompt can say when they're wanted.